The move to unified Claude, which brings chat and Cowork together in one experience, is laid out by Claude Academy in four ordered stages:

1. Understand the change.
2. Review security.
3. Set up and pilot.
4. Roll out to everyone.

These stages are meant for Enterprise Owners, admins and security teams, and they run from the first read through the full rollout.